CLAUDE.md files are markdown files that serve as project-level instructions for Claude Code. They provide project-specific context and instructions, and the Agent SDK reads them automatically when it runs in a directory. Anthropic's Founder's Playbook, a guide to building an AI-native startup, says that functionally they are persistent "memory" for a project.